**Platform support and long waits in a Claude Sonnet 5.6 rollout**

Platform support has to be confirmed once the model ID is updated to `claude-sonnet-5-6`. The check covers the platform, the deployment, the region, the SDK, and any gateway in the request path. A separate step concerns three kinds of applications: those that use LiteLLM, those that stream thinking summaries, and those with a client that waits for text. They should show progress and avoid timeouts. Both steps apply to Messages API code from every starting model.